**Q: It's time to rotate the customer-managed key on one of our Claude API Workspaces. I figured I'd make a new key configuration and point `external_key_id` at it. Right approach?**

No, because `external_key_id` is write-once. This Workspace field, which you can set in the beta Create Workspace endpoint (`POST /v1/organizations/workspaces`), holds the ID of the customer-managed encryption key (CMEK) configuration. Once a key is attached to a Workspace, it cannot be detached or replaced, so you can't point the Workspace at a second configuration.

Rotation takes place in your cloud key management service (KMS). Rotate the underlying key there to get new key material. The Workspace's `external_key_id` keeps the same value before and after the rotation.